Authenticating the Anthropic SDK for Microsoft Foundry with Azure AD (Microsoft Entra) in TypeScript takes imports from two packages. The `AnthropicFoundry` client comes from `@anthropic-ai/foundry-sdk`, while the credential class and the function that builds the token provider come from a different package. They are `DefaultAzureCredential` and `getBearerTokenProvider`, and their package is `@azure/identity`.

```ts
import { AnthropicFoundry } from '@anthropic-ai/foundry-sdk';
import { getBearerTokenProvider, DefaultAzureCredential } from '@azure/identity';
```